An IT administrator is building an onboarding form that attaches an encryption key and a user profile to a Claude Workspace in one step. When it fails she wants to show the exact reason code next to the form.

The form calls the Claude API's beta Update Workspace endpoint, `POST /v1/organizations/workspaces/{workspace_id}`. There, `external_key_id` names a customer-managed encryption key (CMEK) configuration and requires CMEK to be enabled for the organization. `user_profile_id` names a profile that every inference request through the Workspace must then name.

The HTTP 400 codes that name keys or profiles include `external_key_validation_failed`, `external_key_validation_timed_out`, `key_profile_mismatch`, `user_profile_cleared` and `user_profile_not_found`. She reads them from `error.details.error_code`. The form should ask for confirmation before sending, since neither ID can be replaced or removed once set.